A platform engineer at a game studio wants a first automation that cannot damage anything, and red builds eat most of his mornings. Anthropic's AI-native SDLC playbook advises starting CI/CD integration with read-only judgment steps: calling `claude -p`, which runs Claude Code non-interactively, in a pipeline job to triage a failed build, summarize a flaky test or draft the changelog. Write steps come afterwards. The playbook's example step looks like this:

```yaml
- name: Triage failed build
  if: failure()
  run: >
    claude -p "Read the build log at out/build.log. Identify the most
    likely cause, say whether the failure looks flaky or real, and write a
    three-line summary for the PR thread." >> triage.md
```

The condition `if: failure()` makes the step run on a failure. Claude reads `out/build.log`, names the most likely cause, judges whether the failure looks flaky or real, and the output is appended to `triage.md`.